**Q: I already know which speed-up I want to try on my Claude app. How do I check its downsides in the claude-api skill without reading everything?**

Go straight to that change's heading in the levers reference, which sits in `shared/latency-optimization/` beside the `latency-optimize` guide. A lever is one change that can shorten the wait, and each has its own heading covering four things: what the lever is, when it suits, what it risks, and which docs page to fetch. You read the heading you need, when you need it.

Do fetch that docs page. Availability, parameters, headers, limits and prices can change, so the workflow takes them from a page fetched in the current session, and the fetched page wins over the guide.